**How a client and a Claude Managed Agents session exchange events**

Claude Managed Agents (beta, header `anthropic-beta: managed-agents-2026-04-01`) runs an agent inside a session, and the client talks to that session through events. Input goes one way: the client makes a `POST` request to `https://api.anthropic.com/v1/sessions/$SESSION_ID/events` with a JSON body that holds an `events` array. That single endpoint takes `user.message`, `user.custom_tool_result` and `user.tool_confirmation` events.

The simplest input is a user message, whose `content` is an array of content blocks:

```bash
HEADERS=(
  -H "Content-Type: application/json"
  -H "x-api-key: $ANTHROPIC_API_KEY"
  -H "anthropic-version: 2026-10-21"
  -H "anthropic-beta: managed-agents-2026-04-01"
)

curl -X POST https://api.anthropic.com/v1/sessions/$SESSION_ID/events \
  "${HEADERS[@]}" \
  -d '{
    "events": [
      {
        "type": "user.message",
        "content": [{ "type": "text", "text": "Review the auth module for security issues" }]
      }
    ]
  }'
```

Output comes back through either of two GET requests. The first is a stream of server-sent events (SSE), served at `/v1/sessions/$SESSION_ID/events/stream`:

```bash
curl -N https://api.anthropic.com/v1/sessions/$SESSION_ID/events/stream \
  "${HEADERS[@]}"
```

The second is polling. A GET on `https://api.anthropic.com/v1/sessions/$SESSION_ID/events`, the same path that accepts input by POST, returns the session's events. The listing is paginated, and the `page` query parameter fetches the next page:

```bash
curl "https://api.anthropic.com/v1/sessions/$SESSION_ID/events?page=page_abc123" \
  "${HEADERS[@]}"
```

Two paths therefore cover the whole exchange. On `/events`, the HTTP method decides the direction: POST sends events and GET lists them. On `/events/stream`, a GET delivers events as SSE.